To look at the picture Claude is referring to in a Claude Code conversation, open it in your default viewer straight from the reference. The click needs a modifier key that depends on the operating system: Windows and Linux use `Ctrl+Click`, while Mac uses `Cmd+Click`. The thing to click is the image link in Claude's reference, which looks like `[Image #1]`.